`ExampleBrowser` in the Python program below is a made-up driver class, as is its package. Swap in a real provider's package and class, set up as that provider describes. The driver operates the browser for Anthropic's beta browser toolset, and the tool runner runs the agentic loop with `claude-opus-5-6` on the Claude API. The `for` loop sits inside the `with` block that opens the driver.

```python
from anthropic import Anthropic
from example_browser_provider import ExampleBrowser  # made-up provider

client = Anthropic()
with ExampleBrowser() as browser:
    runner = client.beta.messages.tool_runner(
        model="claude-opus-5-6",
        max_tokens=1024,
        tools=[browser],
        messages=[
            {"role": "user", "content": "Open example.com and tell me its heading."}
        ],
    )
    for message in runner:
        print(message)
```